Whether the part label on an NCR (nonconformance report) can be trusted is one question, and what the record says as written is another. In the claude-for-manufacturing plugin, `ncr-writeup` and `root-cause-capa` answer the second from the raw NCR export. For the first they rely on the NCR-to-work-order check, which tests the stated part against the ERP's part for the cited work order and the date against the first output recorded for it. That check runs in the consolidated dataset on `ncrs`, a tab joined on production work order, part and lot.